A team has two versions of a recipe and grocery assistant. One runs its own tool loop on the Messages API, and the other runs on Managed Agents. A developer is hunting for the switch that lets Claude reason after each pantry lookup, expecting to flip it in both.

The behavior is called interleaved thinking, Claude's thinking between tool calls, and how it applies depends on the product. In the Messages API it is on by default, as a part of adaptive thinking. In Managed Agents it is always on, because Managed Agents sets adaptive thinking itself. Neither version needs a separate switch. Claude Opus 4.5 and Claude Haiku 4.5 are the exception: they interleave only with the deprecated extended thinking and the `interleaved-thinking-2025-05-14` beta.